An inventory list, a sales report or a customer feedback summary from your own business makes suitable practice material, provided that you have already looked at it and know it somewhat. After picking the document, you ready it for safe use with AI, and you finish by assessing the output and taking ownership of it. In Claude Academy's AI Fluency for Small Businesses course, these three exercises run in sequence and add up to one complete Delegation-Diligence loop.